**Q: I'm building a chat interface where people ask Claude things like "What open pull requests are there across all my repositories?" Do I have to write all the GitHub plumbing myself?**

You don't have to. Claude does need tools that can access GitHub's API to answer that question, but Model Context Protocol (MCP) lets you get them from elsewhere. Connect your server, acting as an MCP Client, to a GitHub MCP Server. That MCP Server wraps GitHub and contains the tools, each one a schema plus a function, and those tools make the calls to GitHub. Your server talks both ways with Claude and with the GitHub MCP Server, and the GitHub integration tools are written by whoever created that MCP Server instead of by you.